**Why `"my-server"` appears twice in an MCP request**

The repetition is deliberate. A Go call to `client.Beta.Messages.New` that uses the Claude API's MCP connector (beta, flagged with `AnthropicBetaMCPClient2025_11_20`) declares a server in one place and refers to it in another, and neither half is sufficient by itself. The first occurrence, `Name: "my-server"`, belongs to the server entry in `MCPServers`. The second, `MCPServerName: "my-server"`, belongs to a `BetaMCPToolsetParam` in `Tools`. Both must be in one request and point at the same server.